A developer using adaptive thinking on the Claude API should set effort and leave out any token budget, because this thinking mode accepts none. A request that includes a budget anyway is turned away with a 400 `invalid_request_error`. The field to delete is `budget_tokens`, which the error message names directly:

```text
thinking.adaptive.budget_tokens: Extra inputs are not permitted
```